**Q: I'm new to `opusplan` in Claude Code. Is there a dedicated variable for choosing which models it uses?**

You control it through the Opus and Sonnet variables. `opusplan` is a special mode that uses `opus` during Plan Mode and then switches to `sonnet` for execution, so each phase follows its own variable:

- `ANTHROPIC_DEFAULT_OPUS_MODEL` sets the model for `opus`, and for `opusplan` while Plan Mode is active.
- `ANTHROPIC_DEFAULT_SONNET_MODEL` sets the model for `sonnet`, and for `opusplan` when Plan Mode is not active.

```bash
export ANTHROPIC_DEFAULT_OPUS_MODEL='claude-opus-4-8'
export ANTHROPIC_DEFAULT_SONNET_MODEL='claude-sonnet-5'
```

With these values, planning runs on Opus 4.8 and execution runs on Sonnet 5. The plain `opus` and `sonnet` aliases map to those same models. Use your provider's equivalent identifiers where they differ from these names.